# Review comments on a draft summary of Claude API data retention

A teammate wrote four sentences about the Claude API for an onboarding wiki. Each needs a correction.

**Draft:** "The Claude API never retains prompts or outputs."

**Comment:** This overstates the rule. Anthropic does not retain conversation content (prompts and Claude's outputs) by default, but Covered Models are an exception. They require retention for 30 days unless the organization qualifies to use them with zero data retention (ZDR).

**Draft:** "Anything Anthropic stores can be used to train models."

**Comment:** The commitment runs the other way. Retained data is never used for model training without the customer's express permission.

**Draft:** "Stored data expires after one standard period."

**Comment:** Describe it by feature. Anthropic purges retained data on the shortest practical time to live (TTL), the span for which data is held before removal, and aims to give customers control over that span. Send readers to the documentation page of each feature, which states what is held and gives the duration where a specific TTL applies.

**Draft:** "ZDR is the only special arrangement, and it covers every feature."

**Comment:** The Claude API has three data handling arrangements: legacy zero data retention (Legacy ZDR), HIPAA readiness, and Enterprise Frontier Safeguards (EFS ZDR, in beta). The feature eligibility table lists the API features that each one covers. A feature might qualify for ZDR when it has no need to store prompts or responses. When storage cannot be avoided, Anthropic designs for the smallest possible footprint and holds only what is technically necessary for the feature to work.